**The manual tool use loop on the Claude Messages API**

A manual tool use loop calls `client.messages.create` repeatedly from the developer's own code. Whenever `stop_reason` is `"tool_use"`, meaning Claude is calling a tool, the loop runs the tools and appends two messages: the assistant's `response.content`, followed by a user message with the results. Every other stop reason ends the loop. In this Anthropic Python SDK example, `execute_tools` is a function that the developer writes.

```python
def complete_tool_workflow(client, user_query, tools):
    messages = [{"role": "user", "content": user_query}]

    while True:
        response = client.messages.create(
            model="claude-opus-5-6",
            max_tokens=1024,
            messages=messages,
            tools=tools,
        )

        if response.stop_reason == "tool_use":
            tool_results = execute_tools(response.content)
            messages.append({"role": "assistant", "content": response.content})
            messages.append({"role": "user", "content": tool_results})
        else:
            return response
```